**The Auto-fix pull requests switch**

**Auto-fix pull requests** is a switch in Claude Desktop, under **Settings** and then **Claude Code**. Turning it off makes Cowork project threads follow a pull request only when the user asks. It matters where an organization deploys Claude Desktop with its own model provider, has the project coordinator on, and has set up the GitHub connector. The switch can mislead: if the user has never touched it, it can show as off while threads do follow their pull requests. In that case, turn it on and then off again.